**Decision guide: which Zoom sample to open first**

The `build-zoom-team-chat-app` skill, from the partner-built Zoom plugin in Anthropic's knowledge-work-plugins repository, lists both common Zoom Team Chat use cases and sample repositories in Zoom's GitHub organization. A developer can compare a planned project against the skill's short description of each sample.

**If the goal is to learn chatbot basics,** open `zoom/chatbot-nodejs-quickstart`, which the skill describes as the official tutorial.

**If the goal is an AI assistant in chat,** look at `zoom/zoom-chatbot-claude-sample`, a Claude chatbot listed as the AI integration sample. LLM-powered assistants are one of the skill's four integration use cases. The other three are database queries, external API integration and file/image sharing.

**If the bot should search for images,** the skill lists `zoom/unsplash-chatbot` as an image search bot.

**If the project connects chat to an ERP (enterprise resource planning) system,** `zoom/zoom-erp-chatbot-sample` is the enterprise integration sample.

**If the app must create, read, update and delete records,** `zoom/task-manager-sample` is described as a full CRUD app.

**If the project is automation,** the skill's use cases in that category are scheduled messages, auto-responses, data collection and report generation. None of the five short sample descriptions (official tutorial, AI integration, image search bot, enterprise integration, full CRUD app) names automation directly.